**Q: A colleague told me that Anthropic has several official DSA contacts for people in Europe and that I have to work out which one applies to me. Is that right?**

No. Anthropic has one point of contact for EU users under the DSA, so there is nothing to choose between. That single point of contact is the chat tool on the Claude Help Center page "Designated Point of Contact for Users in the EU".

If you are a user in the EU, open that Help Center page and start a support inquiry in the chat tool. The same tool does both jobs: it takes support inquiries from EU users, and it serves as Anthropic's designated contact for them under the DSA.